**Can I still choose an older Fable model in Claude Code?**

*I'd like Fable 5.1 or Fable 5 specifically. How do I ask for those?*

Select them by model ID. On the Anthropic API, use one of these commands inside a session:

```text
/model claude-fable-5-1
/model claude-fable-5
```

You can also start Claude Code on Fable 5.1 with `claude --model claude-fable-5-1`. On other providers, supply that provider's own model ID, or pin the version with the `ANTHROPIC_DEFAULT_FABLE_MODEL` environment variable. Fable 5.1 needs Claude Code v2.1.257 or later. On Pro, Max, Ultra, Team, and Enterprise plans, a `claude-fable-5-1` value saved in your user settings is subject to being moved to the `fable` alias.